**Q: Can an organization get a record of members' Claude Science desktop app sessions and of settings changes?**

Yes, on Enterprise plans with the Compliance API enabled. The organization receives two things: a record of Claude Science settings changes and its own read-only transcripts of members' Claude Science sessions. This coverage is in beta.

Don't treat the transcripts as complete, because some sessions aren't captured. Among the uncaptured ones are sessions in organizations with HIPAA compliance enabled. Transcripts are kept for the organization's own retention period, which is 6 years by default.

Enterprise access to the standalone Claude Science desktop app ended on January 8, 2027.